**Q: What changed in Anthropic's before-and-after tests of its frontend design skill?**

In "Improving frontend design through Skills" (November 12, 2025), Anthropic ran the same prompt without and with the skill, a document of design instructions that Claude loads on demand. No Claude model version was named. There were three comparisons:

- The SaaS landing page moved from Inter font, a purple gradient and a standard layout to distinctive typography, a cohesive color scheme and layered backgrounds.
- The blog layout moved from default system fonts on a flat white background to an editorial typeface with atmospheric depth and refined spacing.
- The admin dashboard moved from standard UI components with minimal visual hierarchy to bold typography, a cohesive dark theme and purposeful motion.